**Q: If I roll out `forceLoginOrgUUID` to Claude Desktop devices that are already on our admin console configuration, do they get knocked off? Some of those profiles name an inference provider too.**

Devices already on your organization's configuration stay on it. What changes is that Claude Desktop ignores the Enterprise Admin Console configuration of any other organization, so a user can't move the device to another organization's setup by signing in. Where the managed profile also sets an inference provider, the device runs on that provider unless a user signs in with a claude.ai account. This assumes Claude Desktop 2.37337.0 or later and a value that includes your organization's ID; if it lists only other IDs, your console's settings stop applying.